**Starting to type or select from NORMAL mode in Claude Code**

With vim-style editing enabled in Claude Code, the key you press in NORMAL mode depends on where new text should go. For text just before the cursor use `i`, and for just after it use `a`. The start of the line takes `I` and the end takes `A`. A new line underneath comes from `o`, and one above from `O`. To select instead, go by characters with `v` or by whole lines with `V`.